**Which multimodel setups has Anthropic actually measured for cost versus quality?**

Two: the advisor pattern and the orchestrator pattern. These are the two shapes in which Anthropic measured adding a second Claude model to balance cost and intelligence. One orchestrator-style test, run in October 2026 on Claude Managed Agents, had Claude Opus 5.5 working with Claude Haiku 5.5 subagents on repository coding tasks. Multimodel architectures count as tradeoffs rather than free savings, and Anthropic describes them as narrower levers than prompt caching, which was usually the largest in its measurements. Anthropic's webinar "Building on the Claude Platform" walks through both patterns: anthropic.com/webinars/building-on-the-claude-platform-claude-fable-5-and-model-orchestration-patterns.